**The user already chatted a bit in Claude Desktop on the new laptop. Can I paste the old app data over the top so everything merges?**

It won't merge. In Claude Desktop on third-party (3P), copying onto an existing application-data directory and replacing same-named files causes the chats made on the new device to vanish from the app. The copy procedure has you delete that directory on the new device first, which also removes whatever the user created in it. To keep their new work, use an export and import, which adds to existing data.

If you go ahead with the copy, begin by quitting Claude Desktop on both devices while staying signed in. Closing the window doesn't count as quitting.